**We have two MCP tunnel installs on one cluster, plus an extra host. How many CA fingerprints belong on the list for a Claude Enterprise leak check?**

Print one certificate authority (CA) fingerprint per install of the tunnel, not per cluster. Installs that share a cluster or host each get printed, and so do stopped installs. The extra host, if it was added to an existing install, uses its first host's CA and brings no CA of its own.

Run the print with each install's own name and cluster context on Helm, or in its own deployment directory on Docker Compose. These fingerprints are the starting list. A proxy can also use an old CA that the command doesn't print, and a following step adds those with the Owner's help.